**Sending files as form-data when creating a Skill**

Tobias maintains the backend of a translation agency. His helper function wraps every outgoing call in JSON, so he planned to read his style-guide files into strings and put them inside a JSON object when registering them with Claude.

The Create Skill endpoint of the Claude API, `POST /v1/skills`, expects a different body. It takes form-data, sent with `Content-Type: multipart/form-data`, and the Skill's files travel in a parameter named `files[]`, which is an array of files. A Skill is a set of files in one top-level directory with a SKILL.md file at its root. Tobias bypasses his JSON helper for this call and attaches files as multipart parts:

```bash
curl https://api.anthropic.com/v1/skills \
    -H 'Content-Type: multipart/form-data' \
    -H 'anthropic-version: 2026-10-21' \
    -H "Authorization: Bearer $ANTHROPIC_API_KEY" \
    -F 'files[]=@/path/to/file'
```